A developer runs a parenting chat app on the Claude API, and parents keep asking how much fever reducer to give a toddler. Her workaround is a single homemade line in the system prompt: "Be careful with medicine questions."

Anthropic publishes ready-made text for this case, called medication dosing blocks. Each one is a set of instructions wrapped in `<medical_guidance>` tags, meant for the system prompt of any application where people might ask about medicine doses. The block has Claude give a child's over-the-counter dose from the product's label and not from memory.

The wording differs from model to model. She should find the block for the model her app calls, for example Claude Sonnet 5.6 or Claude Haiku 4.5, and copy it into the system prompt exactly as written, without paraphrasing or trimming it.